The autoscaler behind a weather-alert texting service adds servers when a storm approaches, and its author wants one more step that lifts the whole company's Claude ceiling at the same moment. The Rate Limits API has no such step. It can read organization-level rate limits, but it can't update them, and higher organization limits have to be requested separately, outside this API.

What this part of the Admin API does change is a workspace's overrides, except on Claude Platform on AWS. Raising an override is no way around the ceiling, because the lower of the workspace value and the organization's limit is enforced. The service can read its organization limits with `client.organization.rate_limits.list` in the Python SDK, compare them with past usage from the Usage and Cost Analytics API, and file the request before storm season.